A florist chain hosts its own S3 bucket for a Claude-based ordering helper supplied by a vendor with many clients, and wants that bucket used for the chain's traffic only. The Terraform file for Enterprise Frontier Safeguards (EFS) on Claude Platform handles this with `user_profile_id`, meant for one customer of a company that offers Claude to its own customers. Setting it changes the external ID:

```hcl
external_id = var.user_profile_id == "" ? "anthropic-efs:${var.organization_id}" : "anthropic-efs:${var.organization_id}:${var.user_profile_id}"
```

With a value, the roles accept only the calls Anthropic makes for that customer. Left empty, they accept calls for the whole organization, which can include the vendor's other customers. The chain must therefore never apply without it, adding `-var "user_profile_id=<user profile ID>"` on every apply unless its copy has the value written in.